Resuming a Claude Code conversation with `claude --continue` or `claude --resume` makes Claude Code reconnect to the Remote Control session recorded in that conversation. Remote Control is the link between a local session and a phone or browser. Claude Code also reconnects automatically after a disconnect. In either situation it may fail to restore the earlier remote session and halt instead of opening a replacement without being asked. When that happens, it displays:

```text
Previous session is unavailable — run /remote-control to start a new one
```